**My dashboard marks any turn with lots of cache read tokens as green. With Claude's cache diagnostics enabled, is that hiding anything?**

Occasionally, yes. On a Messages API turn that passed a real `previous_message_id`, a high `usage.cache_read_input_tokens` can mean two things, and the `diagnostics` field separates them.

| `diagnostics` | Meaning when cache reads are high |
| --- | --- |
| `null` | The prompt cache hit. |
| `cache_miss_reason` with a `*_changed` type | Something changed late in the prompt, but an earlier `cache_control` breakpoint still hit. |

The second row is rare. The `*_changed` types are `model_changed`, `system_changed`, `tools_changed` and `messages_changed`. When one appears beside a high read count, the change is worth fixing but has low impact, so a yellow flag suits it better than an alarm.